etoro Edge, etoro's desktop platform for active traders, was started by agents. "We ran a process where agents built the whole skeleton of the app autonomously for one week," CEO Yoni Assia explained, "before we (aided by our agents) took over and refined it." Three engineers and Claude then carried Edge through thousands of commits from May to its July launch. Anthropic's case study reported that Edge usage had grown every month since launch.